# Charts, queries and keys compared in Canopy

Canopy, the project management app specified by the build plan in Anthropic's archived repository anthropics/riv2025-long-horizon-coding-agent-demo, gives users three kinds of tool for dealing with a set of issues.

| Tool | Purpose | Input |
|---|---|---|
| Reports | Summarize issues | Selecting and clicking |
| JQL-like filter syntax | Pick out issues by condition | A typed query |
| Board and detail shortcuts | Act on an issue | Keys |

**Reports** give the aggregate picture. The sprint report shows completed, carried-over, added and removed issues with a commitment accuracy percentage, and the cumulative flow area chart, stacked by status category, makes bottlenecks visible. Pie charts break issues down by type, priority, assignee or label; a click on a slice filters the board.

**Queries** can state several conditions at once. The `=` sign matches project, type, status, priority, assignee, sprint, epic and labels, and other forms cover special values, text, dates and numbers:

```
assignee = EMPTY
sprint = ACTIVE
text ~ "search term"
created >= -7d
due < 2024-01-15
storyPoints > 5
```

The first line finds unassigned issues and the second refers to the current sprint. `AND`, `OR` and `NOT` combine conditions, parentheses group them, and `ORDER BY field ASC/DESC` sorts.

**Shortcuts** change or open issues. Board keys are the arrows for navigating cards, Enter to open, Space to select, M for assign to me, T for type and P for priority. For issue detail, the plan's shortcuts reference gives E (summary), A (assignee), L (labels), C (comment), Cmd+Enter (save and close) and Escape (close).